**Requests return 200 after my cleanup, so why is the saved transcript still called dirty?**

*I cut injected text out of a Claude API conversation and set `prefix_mismatch_behavior: "drop_block"`. No errors since. My reviewer won't sign off.*

Your reviewer is right. That setting keeps requests succeeding when earlier thinking no longer matches the edited history, but the `thinking` and `redacted_thinking` blocks remain in the history you store. Any of them may quote what you cut, and you can neither read nor edit their contents. Locate where the text first showed up and delete every such block after that point. If it sat in `system` or `tools`, delete them all. Secrets and personal data that you must delete get the same treatment.